**A missing Q4 date filter and what to do about it**

Say a trial run of a new Agent Skill skips a date filter. The useful report to the authoring instance, Claude A, is concrete: "it forgot to filter by date for Q4. Should we add a section about date filtering patterns?" Gaps like this come to light by trying related use cases and observing if the right information is located, rules are applied properly and the task succeeds. The fresh, Skill-loaded instance used for those trials is Claude B.